**The tool has run and its output is in hand: what to send**

With the call allowed and the tool already executed on the client, the last step in Claude Managed Agents (beta) is to report the output to the session. Without an SDK, that is a POST to the session's events URL. The output goes in a text block under `content`, the call is referenced by `custom_tool_use_id`, and the event type is `user.custom_tool_result`.

```bash
curl -X POST https://api.anthropic.com/v1/sessions/$SESSION_ID/events \
  -H "Content-Type: application/json" \
  -H "x-api-key: $ANTHROPIC_API_KEY" \
  -H "anthropic-version: 2026-10-21" \
  -H "anthropic-beta: managed-agents-2026-04-01" \
  -d '{
    "events": [
      {
        "type": "user.custom_tool_result",
        "custom_tool_use_id": "sevt_abc123",
        "content": [{ "type": "text", "text": "No linting errors found." }]
      }
    ]
  }'
```